**Q: If two Claude Code permission rules match the same command, the more specific one wins, right?**

No, specificity plays no part. Claude Code goes through `deny` rules first, `ask` rules second and `allow` rules last, and whichever rule matches first settles the outcome.

Consider these settings:

```json
{
  "permissions": {
    "deny": ["Bash"],
    "allow": ["Bash(npm run *)"]
  }
}
```

The allow rule is narrower, since it targets only commands starting with `npm run`, while the bare `Bash` rule matches every Bash command. Even so, `npm run` commands are blocked, because the deny rule is evaluated first and matches. A precise allow rule therefore can't carve an exception out of a broad deny or ask rule.